# Decision guide: which Claude models have training data that reaches your period?

Use this guide when the recency of a Claude model's training data matters to the task. It considers one property only, the knowledge cutoff, meaning the date up to which a model was trained on data. Start from the latest month your questions will touch.

**Your topic runs past May 2026.** Look at the models with the June 2026 cutoff, the most recent one listed in the Claude Help Center. Claude Haiku 5.5, Claude Sonnet 5.5 and Claude Opus 5.5 each have it, and so do Claude Fable 5.1 and Claude Fable 5.2. On cutoff alone these five are tied.

**Your topic falls between February and April 2026.** Claude Opus 5 joins the candidates, because its training data extends until May 2026, one month short of the June group.

**Your topic falls between September and December 2025.** The January 2026 models come into range. Claude Opus 4.7 and Claude Opus 4.8 both belong here, so choosing between these two makes no difference to the cutoff.

**Your topic ends by mid-2025.** Claude Opus 4.6 and Claude Sonnet 4.6 also qualify, as both were trained on data up until August 2025.

**Your topic is later than June 2026.** None of these models has training data for that period, and each of them may be unaware of what happened or may give inaccurate information about it.

For details on the models beyond their cutoffs, consult the Models overview page in Claude Docs.